**Briefing: header fields and commercial terms on the claude-for-manufacturing intake form**

The intake form is the contract in the claude-for-manufacturing plugin (repository anthropics/claude-plugins-official) that turns a customer's RFQ, or request for quotation, into a consistent record for quoting. Its header describes the inquiry as a whole.

**Required header fields**

- `contract_version` is an integer.
- `site` names the plant that would build the work.
- `customer` is a string.
- `received_at` is a timestamp that includes its time zone.
- `source_documents` lists every file in the package with its name, type and page count.
- `field_sources` maps each field name to the place it was read from.

The arrival time is required because it drives quote turnaround, which is the metric the RFQ-to-quote chain ships against.

**Header fields that can be absent**

Three fields are marked "Degrades" and may be null: `contact` (name, email and phone as given), `rfq_reference` (the customer's own reference) and `response_deadline`. The optional `supersedes_rfq` is filled in when the request revises an earlier RFQ.

**Commercial terms**

Four terms are recorded for the whole inquiry and not per line: `payment`, `freight`, `packaging` and `liability`. Each is written down as the customer stated it. They are on the form because a stated term that never lands there disappears between intake and the quote.

Two rules govern their values. A term the customer never stated is null, which is different from an empty string, and it is entered in the missing register, the form's list of fields that were never stated. A customer term that clashes with the plant's standard is flagged and is not silently accepted.